# How to turn on plugin suggestions for your organization in Claude Code

A plugin marketplace can declare `relevance` blocks in its `marketplace.json` so that Claude Code suggests plugins that match a user's work. Those blocks aren't enough by themselves. In the terminal, users get no suggestions from a marketplace until an administrator allowlists it in managed settings.

## For your organization's own marketplace

1. Add the marketplace's name to the `pluginSuggestionMarketplaces` list.
2. Declare where the marketplace comes from. Every marketplace except the official Anthropic one needs this step. Use either an entry under that name in `extraKnownMarketplaces` or an entry in `strictKnownMarketplaces`.

This `managed-settings.json` does both for a marketplace hosted in a GitHub repository:

```json
{
  "extraKnownMarketplaces": {
    "your-marketplace": {
      "source": {
        "source": "github",
        "repo": "your-org/your-marketplace"
      }
    }
  },
  "pluginSuggestionMarketplaces": ["your-marketplace"]
}
```

The `extraKnownMarketplaces` entry registers the marketplace from `your-org/your-marketplace`, and the last key enables its suggestions under the same name.

## For the official Anthropic marketplace

List the name `claude-plugins-official` and skip the source declaration:

```json
{
  "pluginSuggestionMarketplaces": ["claude-plugins-official"]
}
```

That name can only register from the official Anthropic source, so there is nothing further to declare.

## After the change

When one of a plugin's signals matches and the plugin isn't installed yet, Claude Code suggests it to the user. It doesn't install the plugin automatically.